Reading `.content` from a Claude Messages API reply returns an array of blocks, so a shell script that expects a single string has more work to do. Getting every piece of text out takes three operations: iterate over the blocks, filter to those whose `type` equals `"text"`, and output each one's `text` field. In `jq`, applied to a JSON reply saved in the variable `response`, these chain into a single filter:

```bash
echo "$response" | jq -r '.content[] | select(.type == "text") | .text'
```